**Reading a SKILL.md versus loading the skill**

Getting the text of a `SKILL.md` file is not the same as activating the skill. In the illustrative host design of SEP-2640, the Model Context Protocol (MCP) Skills Extension created 2026-04-23, a generic `read_resource` call yields the file's content and leaves the skill unloaded. Activation happens through one host tool only, which takes the connected server's name and the `SKILL.md` URI as required strings. That tool is `read_skill`:

```json
{
  "name": "read_skill",
  "description": "Load a skill's SKILL.md into context.",
  "inputSchema": {
    "type": "object",
    "properties": {
      "server": {
        "type": "string",
        "description": "Name of the connected MCP server"
      },
      "uri": { "type": "string", "description": "The skill's SKILL.md URI" }
    },
    "required": ["server", "uri"]
  }
}
```